**Q: Our client retries every 503 automatically. After a plugin create got a 503, the retry came back 409. What happened?**

You likely hit `registration_pending`. Create Plugin (`POST /v1/organizations/plugins`, Claude Enterprise organizations only) returns HTTP 503 with that value in `error.details.error_code` when the Plugin and its version were stored but aren't yet usable in claude.ai. Don't retry the create, since the retry returns `plugin_name_taken`. Create a version on the stored Plugin instead, using the IDs in `details`.

The endpoint has two HTTP 409 codes. `plugin_name_taken` means the name is already taken in the marketplace. `skill_name_taken` applies to a Plugin going into the organization's library marketplace when one of its skills has the name of an organization skill that this API does not list.